**The fresh-input check in `modernize-verify`**

The fresh-input check is part of step 4 of `/code-modernization:modernize-verify` in the Code Modernization plugin. It has Claude invent inputs that development did not use, enough that at least 10 remain once those the legacy system refuses are left out. The inputs take the edge cases mentioned by the business rules or, for an uplift to a newer version of the same technology, the deltas. Claude adds boundaries (zero, one either side of a threshold, the largest size), empty and huge values, and unusual order.